**The memory import flow on Claude's legacy memory experience**

Claude's memory import flow moves memories from another AI service into Claude in three steps. First, the user runs an export prompt in the current service to get its stored memory as text. Second, the user opens the import flow in Claude. Third, the exported text goes into the text box and the user clicks "Add to memory." These steps apply to the legacy memory experience (Memory appears under Settings > Capabilities, or "Generate memory from chat history" in the updated layout). Imports are experimental, run on the web and Claude Desktop, and aren't available to Enterprise plans on legacy memory.